**Do I need an extra flag or a "reflect on this result" prompt to get reasoning between tool calls in a Claude API agent?**

Not if the agent uses adaptive thinking on a model that supports it. With `thinking: {type: "adaptive"}` in the request, Claude interleaves thinking between tool calls automatically. Picture an agent that reads a customer profile, looks up orders and then checks inventory: thinking can happen after the profile comes back and again after the orders do, rather than only before the first call. Claude controls when it thinks and how deeply, deciding per request, and you have no token budget to set for those in-between steps.